Volunteers at small charities use a grant-finding agent that may work for a while before replying. To show signs of life, the developer rotates canned captions like "Working hard..." that have nothing to do with what Claude is doing.

Two thinking features on Claude Platform supply real text for that spot, and they cover different moments. Thinking titles are short status lines that say what Claude is working on, streamed while it thinks. They fit the caption area during the stretch before an answer.

Progress updates are short notes that Claude writes between tool calls. They are returned as text while the reasoning stays hidden, so the app can list them as a running log between one funding-database lookup and the next without displaying Claude's reasoning.